# Change request review: archiving an "unused" workspace

**Proposal.** A cleanup ticket lists one workspace for archiving because no engineer remembers using it.

**Decision.** Rejected. That workspace is the default workspace of our Claude Platform OAuth app. (The service is in beta, its behavior can change, and it might not be suitable for production use.)

**Why the workspace matters.** Our customers approve `billing:attribution` connections, which let us charge their Claude organizations for Claude API requests that they direct us to make. The access token of such a connection authenticates as our app's operator service account and runs in the app's default workspace. The API names that setting `connection_token_workspace_id`. When we call `/v1/messages` or `/v1/chat/completions` with the token, the bill goes to that connection's customer. The token works on a listed set of endpoints only, and any other endpoint refuses it.

**What archiving would do.** Archiving the workspace that a connection's tokens run in revokes those tokens. The current access token is included, so it would not run out its remaining minutes.

**Other changes with the same effect.** Reviewers should treat these as equally disruptive to a `billing:attribution` connection:

- **Unlinking**, whether we do it or the customer does.
- **Re-approval with other scopes.** If the customer approves a new authorization request with different scopes for the same user profile and we exchange its code, the new connection takes the place of the earlier one, whose tokens are revoked.
- **Replaying a refresh token.** Each refresh token works once, and the refresh hands back a replacement. Sending the replaced token again more than 30 seconds later revokes the connection's tokens.
- **Revoking a token** of the connection at the revocation endpoint.

**Follow-up.** Compare every future archive candidate with the app's `connection_token_workspace_id` before approval.